Resumable Messages, a beta feature of the Claude API, makes the prompt grow as a turn continues, because earlier output is added to it. That growth can raise costs in two ways. On some models, it can trigger long context pricing. With prompt caching, it can leave the last cache write outside the lookback window, which causes another cache write.